**Questions and answers about the Draup for Sales plugin**

*What is Draup for Sales, and where is it listed?*
It is a plugin in the Claude marketplace, found at claude.com/marketplace/plugins/draup-for-sales. Its listing describes it as "Account intelligence for B2B sellers: priorities, buyers, signals, tech stack, deals and hiring for any company, from Draup's proprietary data."

*Can it change anything in a Draup account?*
No. The connector is read only. It retrieves Draup data and never alters anything in the user's Draup account.

*Does every user get the same access?*
Access is determined per user. It follows each person's Draup subscription and permissions.

*What does "signals" mean in the description?*
Signals are news and events concerning an account, that is, a company being researched. The examples that Draup gives are launches, partnerships, acquisitions, investments and leadership changes.

*Which tools deal with filters?*
The listing names two filter-building tools. One is `build_company_filters_v3` and the other is `build_news_filters_v3`.

*Which tools deal with deals?*
There are two with deals in their names, `customers_deals_v3` and `deals_get_data_count`.

*How do those four tools relate to the rest?*
The remaining tools in the listing fall into two families by prefix: `accounts_` for account-level tools and `ecosystem_` for industry-level tools. The filter-building and deal tools carry neither prefix.